A Team or Enterprise user in chat or Cowork normally confirms every Teams chat message, channel post, and channel reply that Claude sends. That changes if the organization added the Microsoft 365 connector for the first time after November 9, 2026, or if the admin set the tool to Always allow on or after that date. Asking remains the default, but the user may pick Always allow where the admin permits it, and a past Always allow choice can apply immediately, so Claude can stop asking. Where HIPAA is enabled, neither exception to this Microsoft 365 connector confirmation rule applies.